**Q: Reviewing a teammate's PR. The body for `POST /v1/agents` in Claude Managed Agents looks like this. Correct shape?**

```json
{"agent": {"name": "Triage bot", "model": "claude-opus-5-6"}}
```

That shape is wrong, because the `agent` wrapper doesn't belong there. The Managed Agents API for agent objects is flat: `name`, `model`, `system`, `tools` and every other field sit at the top level of the body. Ask for this instead:

```json
{
  "name": "Triage bot",
  "model": "claude-opus-5-6",
  "system": "Sort incoming bug reports by component."
}
```

Flat describes where the fields go, and individual values can still be structured. `tools` is an array, `metadata` is an object, and `model` may be an object such as `{"id": "claude-opus-5-6", "effort": "high"}`. The name `agent` does appear as a parameter elsewhere: session creation uses it to reference an existing agent by ID.